**Continuing a paused grant proposal on a thread**

A grant-writing tool keeps each proposal on a Claude API message thread. A draft from `claude-opus-5-6` pauses partway, and the developer's first idea is to resend the system prompt, the tools and the text so far.

Resumable Messages, a beta feature, needs less than that, because the thread already stores the complete blocks. The tool sends a continue request from the latest paused response, with empty `messages` and the resumption token, and leaves out `system` and `tools`:

```json
{
  "model": "claude-opus-5-6",
  "max_tokens": 32768,
  "messages": [],
  "thread": { "type": "continue", "previous_message_id": "msg_01XFDUDYJgAACzvnptvVoYEL" },
  "resumption": { "type": "enabled", "token": "Er0BCkYIBxgC..." }
}
```

Here `previous_message_id` points at the most recent paused response. Two beta headers, `message-threads-2026-08-12` and `resumption-2026-10-08`, go on every request of the thread, not only on the one that resumes.